`model`, `maxTokens` and `messages` are nested one level down in a message batch request written with the Claude PHP SDK. They are keys of the `params` array, and every request in the batch has a `params` array of its own. Beside `params`, at the top level of the request, sits the ID key, written `customID` or `custom_id`.

```php
[
    'customID' => 'req-1',
    'params' => ['model' => 'claude-opus-5-6', 'maxTokens' => 1024, 'messages' => [...]],
]
```